`@anthropic-ai/google-cloud-sdk` is the npm package that provides the TypeScript client for Claude Models on Google Cloud (Anthropic managed), the Claude API that Anthropic operates and developers reach through a Google Cloud project. It exports `AnthropicGoogleCloud`, a client that is in beta. Use the latest release.

```bash
npm install @anthropic-ai/google-cloud-sdk
```

```typescript
import { AnthropicGoogleCloud } from "@anthropic-ai/google-cloud-sdk";

const client = new AnthropicGoogleCloud();
```